Claude Platform on AWS serves as an alternative home for user profiles in two cases: traffic on Amazon Bedrock and traffic on Vertex AI. A user profile is the record that attributes Claude requests to one end customer, and neither of those platforms has endpoints for creating one. Microsoft Foundry lacks the endpoints too, but the alternative isn't named for it. Profiles for Foundry traffic are created in a Claude API organization, and attribution on Foundry is limited to deployments hosted on Anthropic.